Whenever Leila, an on-call engineer, asks Claude Code to "write up the outage" or "draft the postmortem", it answers without following the template she saved for that job. Her workaround is to paste the template into the chat each time.

The template lives in an Agent Skill, and the place to look is the `description` field in the YAML frontmatter of its SKILL.md file. Hers reads "Creates incident documents", which contains none of the words she types. Claude uses the description to decide whether a skill is relevant, so its language matters. When a skill isn't triggering as expected, add more keywords that match how you actually phrase your requests:

```yaml
---
name: incident-writeup
description: Creates incident documents. Use when asked to write up an outage, draft a postmortem or summarize an incident.
---
```